`BetaManagedAgentsActor`, the type in Anthropic's beta API for memory stores that identifies who performed an operation, is recorded at the moment the operation happens. It is not updated afterwards. As a result, the ID it holds may refer to a user, service account, API key or session that has since been deleted.